A marketing analytics agent has hundreds of reporting functions. Its developer sketched a manual flow: get matching function names, fetch each schema, paste the schemas into a follow-up request, and cap how many come back. It is a lot of plumbing.

The tool search tool on the Claude API handles those steps on Claude 4.5 and later models. When Claude needs additional tools, it issues a search and the API runs it. Matches come back as `tool_reference` blocks, which point to tools in the request's catalog. Up to 5 are returned by default, although Claude can set a `limit` in its search input. The API automatically expands the references into full tool definitions, and Claude selects from the discovered tools and calls them.

The developer's setup is to add `tool_search_tool_regex_20251119` or `tool_search_tool_bm25_20251119` to `tools` and send each reporting function with `defer_loading: true`.